To change content in Valuecase from a conversation, Claude has tools named for each step. Adding or editing items goes through `add_or_edit_content_items` or `edit_content_item`, removal through `delete_content_items`, and inserting an asset library item through `insert_asset_library_item`. A content editing guide is retrieved with `get_content_editing_guide`. These five content-editing tools belong to the Valuecase App, listed on the Claude marketplace for digital sales rooms and onboarding spaces.